**Why is Claude asking me to pick a language when I tap the microphone?**

I just installed Claude for Android and tapped the mic icon for the first time. It wants a language before I can speak. I use both English and German, so am I locked into whatever I pick?

**Answer:** You aren't locked in. The first time you use dictation, the feature that turns spoken prompts into text in Claude for iOS and Claude for Android, you need to select your preferred language. That choice can be changed later in Settings. Tap your initials in the upper right corner, select "Speech Input Language," and choose another language from the dropdown. English and German are both supported, although support for languages other than English, including German, is in beta.